**Why ask Claude for a graph when my syllabus is already an ordered list?**

*I've taught this course for years and I know every topic cold. My syllabus is a numbered list of weeks. What would a diagram from Claude tell me that the list doesn't?*

A list shows position but not the reason for it. A week that sits where it does because later material needs it looks identical to a week that landed there out of habit, or because the textbook put that chapter next. When you attach the syllabus and ask Claude about the order, the dependency graph it draws in the chat pulls those two cases apart. Prerequisite-bound weeks are distinguished from habit-bound ones, which shows you where there is room to rearrange.